**A `finally` block that throws away audiobook chapter markers**

An audiobook producer runs an agent on a self-hosted Claude Managed Agents server to write one marker file per chapter. The job deletes the session in a `finally` block, which runs no matter how the earlier steps ended. On long books, some marker files are gone for good.

Deleting a session deletes its outputs, so the download has to come first. The timeout path needs extra care. The job waits up to 5 minutes for `session.files_synced`, the event that the server sends when it finishes copying a turn's outputs. When that wait reaches its limit, the server might still be copying.

The job should check that it has every file, here one per chapter, before it deletes the session. The event is in preview, is subject to change and requires the `self-hosted-files-2026-12-09` beta.